**Will "Refund/Exchange " with a trailing space get marked wrong in Anthropic's ticket routing evaluation? What about "Refund"?**

The trailing space is harmless, but "Refund" fails against an expected `Refund/Exchange`. The Python evaluation function strips leading and trailing whitespace from both labels and then requires an exact string match:

```python
correct = actual_intent.strip() == intent.strip()
```

In that line, `intent` is the label extracted from Claude's `<intent>` tags, and `actual_intent` is the known answer passed in from your test cases. Partial or near matches score as incorrect, so write test labels exactly as the valid intents appear in the prompt. The same parameter is named `actualIntent` in the TypeScript, C#, Go and Java versions and `$actualIntent` in PHP.